A game-studio tools programmer wants to add a time note to each request his Claude agents send. His string concatenation works on the opening prompt but breaks once the latest message holds tool results.

`stamp_elapsed`, from the Claude Cookbook recipe "Multi-agent teams under latency pressure and budgets" (Python, Messages API), handles each shape. Here `clock` is the team's shared `TeamClock`, whose `note()` returns a line like `[elapsed 192s]`:

```python
def stamp_elapsed(messages: list[dict], clock: TeamClock) -> str:
    line = clock.note()
    last = messages[-1]
    content = last["content"]
    if isinstance(content, str):
        last["content"] = [{"type": "text", "text": content}, {"type": "text", "text": line}]
    elif content and content[-1].get("type") == "tool_result":
        content[-1]["content"] += f"\n\n{line}"
    else:
        content.append({"type": "text", "text": line})
    return line
```

A string prompt becomes two text blocks, the prompt and then the clock line. A trailing `tool_result` block gets the line added to its content after a blank line. Anything else receives a new text block. Earlier clock lines stay in the history, so an agent can see how long each of its own steps took.